**Invalid header names in MCP tool schemas**

An empty string, a string with `\r` or `\n` or another control character, and a string outside the `1*tchar` token syntax of RFC 9110 Section 5.1 are all forbidden as the name part of an `Mcp-Param-{name}` header in Model Context Protocol (MCP) revision 2026-07-28, Streamable HTTP transport. Two names in one tool's `inputSchema` that differ only in letter case are forbidden too. These rules govern the value of the `x-mcp-header` property, which marks a tool parameter for mirroring into a header. This schema fragment breaks the uniqueness rule:

```json
"region": { "type": "string", "x-mcp-header": "Region" },
"fallback": { "type": "string", "x-mcp-header": "region" }
```